# Worked example: matching questions to Salesloft tool names in Claude

The Claude marketplace listing for Salesloft says that users can ask Claude about deals, accounts, contacts, conversations and pipeline status. This exercise takes two such subjects and finds the tool names on the listing that relate to them. It works from the names alone.

**Question 1: a user asks about a conversation.** Four of the integration's tools have "conversation" in their names:

1. `search_conversations`
2. `conversation_by_id`
3. `conversation_recording_by_id`
4. `conversation_transcript_by_id`

The first is a search tool, and the other three share the `_by_id` ending. The fourth name mentions transcripts, which also appear in the listing's claim about grounding: it says answers are grounded in real engagement data, call transcripts and deal activity.

**Question 2: a user asks about an account.** Here the search tool with the matching name is `search_accounts`. It belongs to a set of five search tools, whose other members are `search_conversations`, `search_opportunities`, `search_people` and `search_users`.

**Checking the overlap.** One tool, `search_conversations`, belongs to both groups, since it is a search tool and a conversation tool. Adding four conversation tools to five search tools therefore gives eight distinct Salesloft tools rather than nine.